**Server Tool Use and Tool Use blocks in PTC traces**

Server Tool Use blocks hold the code that Claude writes during Programmatic Tool Calling (PTC) on the Claude API, while Tool Use blocks hold the tool calls that this code makes. The Claude Cookbook traces from November 24, 2025 (`claude-sonnet-4-6`) labeled them differently. A Server Tool Use block had an ID with the `srvtoolu_` prefix, such as `srvtoolu_015GTpFmCbd2JPAQLAioB4Qb`, and the caller "direct". Each Tool Use block had a `toolu_` ID, such as `toolu_01EaaJ3SikeniibPsEdAqXo8`, and the caller "code execution environment".